Priya is a contractor working from her own laptop, which the client's IT team does not manage. The client routes Claude Code through its Claude apps gateway, and she wants her sign-in to open on that gateway without keeping a note about where to log in.

Claude Code 2.1.295 (October 8, 2026) added support for two keys in a person's own user settings, on machines with no managed settings. Priya adds both, with the client's gateway address in place of the example:

```json
{
  "forceLoginMethod": "gateway",
  "forceLoginGatewayUrl": "https://gateway.example.com"
}
```

`forceLoginMethod` selects the gateway as the login method, and `forceLoginGatewayUrl` names the gateway. When she runs `/login`, it opens on that Claude apps gateway. The support for user settings applies to machines that have no managed settings, which describes her laptop.